`stream` is an optional boolean in the Claude Messages API request body. Set to `true`, it makes the response arrive incrementally as server-sent events, and the SDKs return a raw event stream.

```json
{"stream": true}
```

The TypeScript, Python and Ruby SDKs have a recommended alternative to setting the flag directly: `messages.stream()`. That method sets `stream` for the caller and accumulates the events into the final message.